**Q: If my CRM and my ad platform disagree, that means something is broken and needs fixing until they match, doesn't it?**

The ad-manager skill in Anthropic's Small Business plugin takes the opposite view: "The two will never match. The gap is information, not an error." Part of the gap comes from the CRM (customer relationship management system) reporting fewer ad-driven results, and the skill names three causes. The field that records where a lead came from is blank on records created by hand. Phone calls and walk-ins carry no digital source at all. And some form fills never became a CRM record. Platforms, for their part, report more through things like view-through conversions, so the skill has Claude show both figures side by side.